**Q: Setup finished, and only then did I notice that our Claude Enterprise MCP tunnel install had saved an ID that isn't the right one. Is that value locked in?**

It isn't locked. When setup for an MCP tunnel in Claude Enterprise stores a wrong ID, you can correct the stored value, and a wrong domain can be corrected as well. Anthropic provides a dedicated procedure for a wrong domain or ID, separate from the setup repairs for running setup again or revoking an unused CA (certificate authority). Follow the correction procedure before you consider anything drastic. The **Archive** action in a tunnel's three-dot menu is permanent, so you couldn't take it back after finding that only the saved value needed fixing.